**Q: Half of our Slack workspace has never signed up for Claude. Are those people locked out of tagging it?**

They aren't, out of the box. Once the Slack workspace is paired with your Claude organization, anyone in that workspace can tag Claude by default, whether or not they have a Claude account. Claude Tag, the product that puts Claude to work in a team's Slack channels, answers using the tools your team has connected, such as Google Drive, BigQuery and GitHub. A teammate with no Claude login can therefore tag Claude in a channel and get an answer that draws on those connected tools. Claude Tag needs a Team or Enterprise plan.